# Pairing session: "Why did my loop exit straight away?"

Two developers are looking at a Python client for Claude Managed Agents. It answers custom tool calls, meaning calls to tools that run in the client's own code.

**Noor:** I swapped the simple streaming loop for the reference custom tool loop. Now the program ends before the agent does anything.

**Teo:** When do you send the `user.message`?

**Noor:** After the loop starts. That's what I did before, with this stream already open:

```python
with client.beta.sessions.events.stream(session.id) as stream:
    for event in stream:
        ...
```

**Teo:** That order is correct for the simple loop: stream first, message second. The reference loop reverses it. Send the message, then start the loop.

**Noor:** Why would it care?

**Teo:** Its first act is to read the session's history. If the last turn recorded there has finished, it ends at once. You're reusing a session whose previous turn is over, and your new message hasn't gone out yet, so it quits.

**Noor:** I'll move the send up. Can I keep my two helper functions?

**Teo:** The names stay, but `call_tool` and `approved_by_user` must become `async`. The reference loop answers calls side by side and awaits both:

```python
approved = await approved_by_user(call.name, call.input)
text = await call_tool(call.name, call.input)
```

**Noor:** So one call can wait for a person while another is running.

**Teo:** Right. Check your versions before you deploy, too. The floor is Python 3.11, and `anthropic` has to be 2.19.0 or newer.

**Noor:** Why that release?

**Teo:** It's the earliest one in which custom tools have permission policies.